Five edits came out of a rename across three files in a Claude Code test run with Claude Sonnet 5, and each of them could be reached in the review pane through Prev, Next and Close. In the same testing, creating a new file with the Write tool appeared as a single step. These are the results that the README of Replay Theater, an example mod in anthropics/claude-code-playground, reports for its edit-by-edit replay.